**Q:** Background job, nobody watching the output, so streaming seems pointless. I just want one very long report from Claude via the Anthropic Rust SDK. Plain `create()` is fine, right?

**A:** Not when `max_tokens` is large. The Rust SDK (currently in beta) returns an error if a reply with a large `max_tokens` value isn't streamed, so a request such as `max_tokens(64_000)` should go through `create_stream()`. You don't have to process individual events, though. Open the stream with `accumulate()`, which builds the full message, leave out the event loop, and await `final_message()`:

```rust
let question = MessageParam::user("Write a detailed report on tide pools.");
let params = MessageCreateParams::builder()
    .model(Model::ClaudeOpus5_6)
    .max_tokens(64_000)
    .messages([question])
    .build();
let stream = client.messages().create_stream(params).accumulate().await?;
let message = stream.final_message().await?;
```

Your job receives only the finished message.